**When one Get action covers several routes**

IAM actions on Claude Platform on AWS live in the `aws-external-anthropic` namespace and follow the AWS `VerbNoun` convention. An action does not always correspond to a single route. Several `Get` actions reach the content or versions beneath a resource as well as the resource itself.

Files are the clearest case. `GetFile` permits reading metadata at `GET /v1/files/{id}` and downloading bytes at `GET /v1/files/{id}/content`. The other file actions have one route each: `CreateFile` for `POST /v1/files`, `ListFiles` for `GET /v1/files`, and `DeleteFile` for `DELETE /v1/files/{id}`.

Message batches follow the same pattern. The results at `GET /v1/messages/batches/{id}/results` fall under `GetBatchInference`, the action that also guards the metadata at `GET /v1/messages/batches/{id}`. Permission to read a batch includes permission to download its output.

`GetSkill` spans four routes: `GET /v1/skills/{id}`, the version list at `/v1/skills/{id}/versions`, one version at `/v1/skills/{id}/versions/{version}`, and that version's content at `/v1/skills/{id}/versions/{version}/content`. Listing skills with `GET /v1/skills` uses `ListSkills`, while `POST /v1/skills` uses `CreateSkill` and `DELETE /v1/skills/{id}` uses `DeleteSkill`.

In Claude Managed Agents, `GetAgent` authorizes `GET /v1/agents/{id}` along with `GET /v1/agents/{id}/versions`. The remaining agent actions are `ListAgents` (`GET /v1/agents`), `CreateAgent` (`POST /v1/agents`), `UpdateAgent` (`POST /v1/agents/{id}`) and `ArchiveAgent` (`POST /v1/agents/{id}/archive`).

Version lists for both skills and agents sit under the `Get` action, not the `List` action. CloudTrail treats the file, batch, skill and agent actions as Data events, meaning data-plane operations.